**Where is the credit token on a Haiku 5.5 refusal?**

*Claude Haiku 5.5 turned down a request and I'm hunting for the fallback credit to pass along on my resend. Also, do I wipe its thinking first?*

There is no credit to find. Claude Haiku 5.5 has no fallback credit, so when you resend the request to a different model, you pay the full price of writing that model's cache.

Because the retry carries no credit token, you can choose any model for it. As for earlier `thinking` and `redacted_thinking` blocks, a tokenless retry may keep or remove them, and you should keep them when the new model can read them. Some models do read Claude Haiku 5.5's blocks, so check your target model before deleting anything.